Maren runs operations at a furniture wholesaler, and nearly every supplier agreement, price sheet and planning deck her company owns is stored in Box. She uses Claude for drafting and analysis, and she wants it to work with that stored material.

The Box connector, listed in the Claude marketplace, is built for her case. A connector links Claude to an outside service, and this one connects Claude to an organization's enterprise content in Box. Its listing sums up the purpose as "Find, analyze and create with Box content in Claude." For Maren, that covers locating a supplier agreement, examining what it says, and producing new material from it. She starts from the Box listing in the Claude marketplace and chooses "Add to Claude."